An integration that needs a button, a form, a dropdown or a rich card in a Zoom Team Chat message cannot get it from the user-level Team Chat API. The same is true of slash commands, webhooks, button click handling and form submissions. The feature comparison in the Zoom Plugin's API Selection Guide marks all eight as unsupported there and as supported by the bot-level Zoom Chatbot API.